Other machines on your network can remain covered by inspection and by Tenant Restrictions (network-level access control) while a Claude Enterprise MCP tunnel bypasses TLS interception. To get that result, have the forward proxy skip interception of `elm.relay.anthropic.com` and `maple.relay.anthropic.com` solely for traffic from the tunnel stack's egress addresses. This choice is known as exempting the tunnel client.